**Finding safety evaluations for Claude Opus 5.5**

How was Claude Opus 5.5 evaluated for safety, and what was decided about deploying it? A team that builds on the model through the Claude API, under the ID `claude-opus-5-5`, can look up both questions in one place. Safety evaluations and deployment decisions for this model are covered by its system card, which Anthropic hosts at https://www.anthropic.com/claude-opus-5-5-system-card.